The request limit in a contract-drafting assistant was set low on purpose, yet usage data shows the reviewing model producing thousands of tokens each time it is consulted.

That assistant uses the Claude advisor tool (beta, header `advisor-tool-2026-03-01`), in which an executor model asks a stronger advisor model for guidance. The top-level `max_tokens` of a Messages API request puts no bound on what the advisor writes, and that output is the advisor's largest cost driver. A hard bound needs its own `max_tokens` inside the tool definition, shown here in Python:

```python
tools = [
    {
        "type": "advisor_20260301",
        "name": "advisor",
        "model": "claude-opus-5-6",
        "max_tokens": 2048,
    }
]
```

This field belongs to the Messages API. Managed Agents configures `advisor` in the agent's `multiagent` block, and that setting offers neither `max_tokens` nor `max_uses`.